**Q: I heard the Long-Horizon Coding Agent Demo passed all its tests in a run. So coverage was evenly spread across the stack?**

A: The pass rate was perfect, but the spread was uneven. The most recent successful run recorded in the archived demo's ONBOARDING.md guide, issue #22, had 54/54 tests passing: 3 shared, 7 infrastructure, 6 backend and 38 frontend.

The guide's author judged the frontend the most thoroughly tested area and called shared and infrastructure under-tested. The author also observed that the agent "tends to write more frontend tests when given freedom." The model that the guide lists for the agent is `us.anthropic.claude-opus-4-6-v1` via Amazon Bedrock.